# Worked Example: Tracing Shutdown in the Zoom Video SDK Linux Bot

Suppose the example bot from the Zoom plugin's Video SDK Linux session-join guide (anthropics/knowledge-work-plugins) is in a session. It created its loop with `g_main_loop_new(NULL, FALSE)`, scheduled a check with `g_timeout_add(100, glib_timeout_callback, delegate)`, and is now blocked inside `g_main_loop_run(g_loop)`, the thread on which SDK events are dispatched. Two paths end that call.

**Path 1: the operator presses Ctrl+C.** A single handler, registered for `SIGINT` and `SIGTERM`, runs:

```cpp
void signalHandler(int signum) {
    printf("\nReceived signal %d, cleaning up...\n", signum);
    if (delegate) {
        delegate->stop();
    }
    if (g_loop) {
        g_main_loop_quit(g_loop);
    }
}
```

**Path 2: the delegate stops running.** `BotDelegate`, the class that receives SDK callbacks, exposes `isRunning()`. Each time the timeout callback finds it true, it returns `TRUE` and is called again. When it finds it false, for instance after `onSessionLeave()` has cleared the running flag, it calls `g_main_loop_quit(g_loop)` and returns `FALSE` so that GLib drops the timeout source.

Either way, `g_main_loop_run` returns, `g_main_loop_unref(g_loop)` releases the loop, and the same cleanup follows:

```cpp
if (video_sdk_obj->isInSession()) {
    video_sdk_obj->leaveSession(false);
    std::this_thread::sleep_for(std::chrono::milliseconds(500));
}
video_sdk_obj->cleanup();
DestroyZoomVideoSDKObj();
delete delegate;
```

The leave call and its 500-millisecond wait happen only while the bot is still in the session. The last three statements always run.